**How do I change the name of an RBAC group through the Claude API?**

We have a group with a typo in its name and I'd like to fix it from a script.

**Answer:** Use the Update RBAC Group endpoint, `POST /v1/organizations/rbac_groups/{rbac_group_id}`. Its job is to change an RBAC Group's name: put the group's ID in the path and send the corrected name in the JSON body as `name`.

Two conditions apply. The RBAC Groups API is offered only to Claude Enterprise organizations. Also, a group that an identity provider provisioned, which has the source type `"scim"`, can't be modified through the API, so this call won't fix the typo on such a group.